**Got "duplicates an earlier entry in the fallback chain." What now?**

*I merged two teams' fallback lists for a Claude API call and didn't notice a repeat.*

Delete one of the two entries and resend. Server-side fallback (beta, header `server-side-fallback-2026-07-01`) rejects a `fallbacks` list in which two entries resolve to the same model. The response is a 400 `invalid_request_error` with this message:

```text
`fallbacks[{index}].model` '{entry}' duplicates an earlier entry in the fallback chain.
```

The `{index}` and `{entry}` values point you to the repeat. The test is whether two entries resolve to one model, so check which model each entry of the merged list ends up at. It doesn't matter to this error which of the pair you keep.